**One endpoint or process for old and new MCP clients**

Clients that start with an `initialize` handshake (legacy, `2025-11-25` and earlier) and clients that attach `_meta` to every request (modern, `2026-07-28` and later) can be handled at the same time by a single endpoint or a single process. Model Context Protocol (MCP) revision `2026-07-28` allows this as an option at the MAY level and does not mandate it. The allowance applies to a server that supports both kinds of version, which MCP names a dual-era server.